**We have a `train_score` in `summary.json` but no per-case values for it. Can the hillclimb report still show it?**

Yes, `variants[].metrics` in the hillclimb state schema (v2) exists for that case. It is a fallback for metrics that never show up in any example's `scores`, and a `train_score` pulled from `summary.json` is a typical one. Put the value on the variant and the renderer can use it.

Watch for one limit: the fallback cannot override per-row data. Once a metric appears in the rows' `scores`, the per-variant `metrics` value for it is ignored, and the report computes the aggregate from `examples[].results` instead.